**Recipe: a thin adapter between Admin API or Analytics API responses and your own schema**

An adapter is a small layer that copies fields out of API responses into names that your application owns. With one in place, the move to Claude API version `2026-10-21` touches a single file. That version drops the old names of renamed fields from Admin API and Claude Enterprise Analytics API responses.

The Python functions below read parsed JSON objects, with the previous field name in each comment.

```python
# Admin API
def group_roles(group):      return group["role_ids"]         # was roles
def member_group(member):    return member["rbac_group_id"]   # was group_id
def role_label(role):        return role["display_name"]      # was name
def limit_kind(limit):       return limit["group"]["type"]    # was group_type
def key_scope(key):          return key["scope"]              # was workspace_id

# Claude Enterprise Analytics API
def user_email(row):         return row["actor"]["email_address"]  # was actor.email
def activity(response):      return response["data"]               # was summaries
```

The first three cover RBAC groups, RBAC group members and RBAC roles. `group.type` appears on organization and workspace rate limits. `actor.email_address` is in per-user usage and cost reports, and `data` holds activity summaries.

`key_scope` needs extra care, because the values differ as well as the name. Under `2023-06-01`, default-workspace keys and organization keys both showed a `null` `workspace_id`. Now a default-workspace key has its workspace's real ID in `scope.workspace_id`, and an organization key is `{"type": "organization"}` with no `workspace_id`.

Ship the adapter together with any SDK or `ant` CLI upgrade. The major versions built for `2026-10-21` send that version header on every request in place of `2023-06-01`, from their Amazon Bedrock and Google Cloud clients too, and the old field names are gone from SDK types and CLI output.